# Incident Notes: Three Faults in One Shared Conversation Cache

Our tutoring service calls a Claude API model with preserved thinking, which validates each replayed `thinking` block against the conversation before it. After we moved histories into a shared cache, three separate faults surfaced.

**Fault A: crossed sessions.** Long conversations reported pattern `foreign_prefix`, kind `unrelated`. Comparing request pairs was impossible, because the replayed block came from a different conversation. Short conversations misled us: the same bug there reports an ordinary `multiple` / `system_and_tools_changed`, so we first inspected prompts and tools. The cache key was the student id, and two open lessons shared it. Correcting the session keying resolved both reports.

**Fault B: lossy objects.** The diff script `prefix_diff.py` then showed many `changed at char N` lines across messages and block types. That is the mark of `reserialized` (`blocks_modified`). The cache stored our lesson objects through `to_dict` and rebuilt them with `from_dict`, and one setter called `.strip()` on content. Such round trips change interior whitespace, number formatting, keys and text. JSON re-encoding of history is another common source. We now cache the wire JSON and replay it as is.

**Fault C: empty thinking blocks.** The old serializer skipped `thinking` blocks with no text, which can produce `predecessor_missing` or `predecessor_reordered`. A quick patch kept those blocks, but our Python helper still removed empty values:

```python
block = {k: v for k, v in block.items() if v}   # drops an empty "thinking" field
```

A block without its empty `thinking` field gets a 400. Deleting the helper made empty blocks replay intact, field included.